An engineering manager's developer has lost a work laptop, and before acting the manager wants to know what cutting off the developer's Claude sessions will and won't reach. The developer uses Claude Code, Claude Desktop and Cowork.

On Claude Team and Enterprise plans, the beta "Sign out everywhere" action in Organization settings > Members ends the member's sessions on all devices and revokes their trusted devices. Any Claude Code or Claude Desktop session authorized for the organization will require a fresh sign-in the next time it is used.

Two things are left untouched. Scheduled Claude Code routines continue to run, and computers connected to Cowork stay linked. The manager shouldn't count on the sign-out to stop the developer's routines or to disconnect a computer from Cowork.